Safety Case review access in a Google Cloud Storage bucket is something you grant yourself in Google Cloud IAM. The Enterprise Frontier Safeguards (EFS, in beta) setup file doesn't give your team the access to review or respond to cases. Reviewing requires list and read access to these folders inside your organization's folder:

- `transcripts/`
- `review-cases/`
- `review-summaries/`
- `review-notices/`
- `review-responses/`

Limit the read access to those five folders.